**Interleaved thinking, progress updates and thinking titles**

Interleaved thinking is a Claude Platform thinking feature in which Claude thinks between tool calls, considering each result before it acts. Progress updates also appear between tool calls: they are short notes written by Claude and returned as text, while the reasoning itself stays hidden. Thinking titles are short status lines, streamed while Claude thinks, that say what Claude is working on. All three belong to thinking, where Claude works through a problem in thinking blocks.